**Plugin monitors in Claude Code**

Monitors are background shell commands that a Claude Code plugin can include. Claude Code starts them on its own at one of three moments: when the session starts, when you reload plugins, or the first time a named skill runs. A monitor has your full user permissions and runs outside the Claude Code sandbox, so it belongs among the things to consider before you install a plugin.